# Practice problems: visual tokens on Claude, with solutions

Background: Claude models split an image into 28×28-pixel patches, each called a visual token, and the count is `⌈width / 28⌉ × ⌈height / 28⌉`. Claude 4.7 and later models belong to the high-resolution tier (long edge up to 2,576 px, up to 4,784 visual tokens), which is active automatically with no beta header or client-side opt-in. All other models belong to the standard tier (1,568 px, 1,568 tokens). Images over either limit are downscaled by default.

**Problem 1.** How many tokens does a 200x200 px thumbnail use?

*Solution.* 200 / 28 rounds up to 8, and 8 × 8 = 64. Neither tier resizes it.

**Problem 2.** Is a 1092x1092 px image resized on the standard tier?

*Solution.* No. It needs 39 × 39 = 1,521 tokens, which fits both tiers.

**Problem 3.** What happens to a 2000x1500 px photo on each tier?

*Solution.* At full size it needs 72 × 54 = 3,888 tokens, so the high-resolution tier keeps it unchanged. The standard tier reduces it to 1269x952 px, or 1,564 tokens.

**Problem 4.** Estimate the input cost of 1,000 images at 1000x1000 px on Claude Haiku 4.5 (standard tier, $1 USD per million input tokens) and Claude Opus 5.6 (high-resolution tier, $4 USD per million).

*Solution.* Each image is 36 × 36 = 1,296 tokens on both tiers. Multiplying by the per-token price gives about $1.30 USD on Claude Haiku 4.5 and about $5.18 USD on Claude Opus 5.6.